Whenever someone edits the model name in the config file of a comic book price tracker, the team finds out by trial and error whether Claude can still script its price lookups. The developer would rather have the service confirm this at startup.

The scripting is programmatic tool calling, where Claude writes code that calls the tracker's tools inside a code execution container. Claude Platform's Models API reports support for it. Reading a model's `capabilities.code_execution.supported` value tells the developer, before any request is sent, whether that model supports programmatic tool calling.

A startup check can read that field for the configured model and enable the scripted path only when support is there. Tool version acceptance is a poor substitute. The feature needs `code_execution_20260120` or later, but Claude Haiku 4.5 accepts those versions without supporting programmatic tool calling.